**Cutting off a suspect sandbox: code, token, credentials**

Three things need attention when a sandbox on a self-hosted Claude Managed Agents server must be shut down: the running code, the session's entry in the environment's queue (its work item), and the credentials within the sandbox's reach. After pausing the session's agent, handle them in that order by stopping the sandbox, force-stopping the work item, then revoking and replacing the credentials. An empty match from the stop command is a cue to recheck the session ID and the Docker host or namespace. Kubernetes operators must also stop the session's `Terminating` pods.